An empty project folder has been open for two evenings on the laptop of a developer who volunteers for an amateur astronomy club. He would like to put a Claude-based app in front of members, and he learns best by deploying something complete and then looking at how it was put together. Isolated snippets have not got him moving.

Quickstarts are the Claude Platform resource that matches this. They are applications already built with the Claude API, and they are deployable. Their home is GitHub, in the repository `anthropics/claude-quickstarts`:

```
https://github.com/anthropics/claude-quickstarts
```

His next step is to visit that repository, look through the applications there, and choose one to deploy as a starting point for the club's app. That gives him a whole application built on the API to study and adapt.